Claude Duet, Anthropic's proactive agent, shares the usage limits of the user's plan with the rest of Claude during its research preview. It uses those limits differently than a typical conversation does. The background checks that Claude Duet runs count toward them, and larger tasks, such as building a financial model or a deck, require more model turns and background work.